Moving a request from Claude Opus 5 to Claude Opus 5.5, Claude Opus 5.6 or Claude Sonnet 5.6 changes the default effort from `high` to `medium`. On those three models thinking cannot be disabled or budgeted, so deeper or shallower thinking comes from choosing an effort level. In the Claude Java SDK, that level goes inside an `OutputConfig`. This request asks Opus 5.6 for `HIGH` in place of its default:

```java
MessageCreateParams params = MessageCreateParams.builder()
    .model("claude-opus-5-6")
    .maxTokens(16000L)
    .outputConfig(OutputConfig.builder().effort(OutputConfig.Effort.HIGH).build())
    .addUserMessage("What is 27 * 453?")
    .build();
```